**Q: So I've been reading about Agent Skills and I'd love to try them from my Python app. The app uses an Anthropic SDK version from September 2025. Is that too old?**

Yes, it is slightly too old. The Anthropic Python SDK added support for agent skills in version 0.71.0, released on 2025-10-16. The September 2025 releases ran from 0.65.0 to 0.69.0, and all of them predate that support, as does 0.70.0 from 2025-10-15.

Version 0.71.0 is the first release with agent skills support. When choosing how far to upgrade, note that version 0.124.0 (2026-08-19) later reported that the Files and Skills APIs had become generally available.